**Q: As I understand it, the SRE cookbook for Claude Managed Agents gets paged, writes a fix and merges it with nobody involved. Correct?**

No, a person approves before the merge. The sre_incident_responder cookbook starts from a pager alert, investigates, opens a PR, then pauses for human approval, and the merge comes after that pause. According to the launch-your-agent example bank (collected 2026-06-14), it demonstrates sessions triggered by events through a webhook, custom tools, human-in-the-loop gating and Skills. The bank points to it as the reference for ops and on-call agents, and more generally for any "act, then wait for approval" flow.